`messages.0.content.0.compaction.citations: Extra inputs are not permitted` is an example of the 400 validation error the Claude API gives when a signed `compaction` block returns with fields the API never sent, such as `citations: null`. The block is the summary from on-demand compaction (beta `compact-2026-09-04`), and it must be resent exactly as received. Changing its `signature` or `content` fails too, with 400 `compaction_signature_invalid` or `compaction_content_mismatch`. In Python, keep the returned content as is:

```python
history = [{"role": "assistant", "content": summary.content}]
```